Lena maintains a Python agent that briefs a startup's CEO. Her workaround so far is to prepend "answer like you're talking to an executive" to every query. She has now written `executive.md` in `chief_of_staff_agent/.claude/output-styles/` and wants to switch it on once, at client creation.

That file is an output style, the Claude Agent SDK feature for tailoring one agent's writing to an audience. In the Python SDK, she selects it by passing a JSON string to `settings` and including `setting_sources=["project"]`:

```python
from claude_agent_sdk import ClaudeAgentOptions, ClaudeSDKClient

MODEL = "claude-opus-5-5"

async with ClaudeSDKClient(
    options=ClaudeAgentOptions(
        model=MODEL,
        cwd="chief_of_staff_agent",
        settings='{"outputStyle": "executive"}',
        setting_sources=["project"],
    )
) as agent:
    await agent.query("What's our current runway?")
```

Note that `settings` takes a string of JSON whose `outputStyle` key names the style, while `setting_sources` must contain `"project"` or the style file isn't loaded.